With `allOf`, a Claude structured outputs schema combines several schemas for one value. It is supported for JSON outputs and strict tools, with two uses that return a 400 error. The first is a conflict between the schemas, as with these different `type` values:

```json
{ "allOf": [{ "type": "string" }, { "type": "boolean" }] }
```

The second is a list of two or more schemas in which one directly contains `$ref`, `anyOf`, or `allOf`. Some rules and limits differ on Claude 5.5 and earlier models.